An output style in Claude Code gives Claude instructions to follow about its role, tone, and response format. It is not a guarantee: a style can't ensure that something always happens or never happens. For an action that has to occur every time, such as formatting after each edit or blocking a command, Claude Code's hook feature is the one to use instead of an output style.